A travel-itinerary startup is replacing hand-built HTTP calls to the Claude API with the Anthropic Python SDK. The old code attached a header naming the API version to every request, and the developer is looking for where to paste that line.

There is nothing to paste. The SDK adds the `anthropic-version` header automatically, and its value is the API version that belongs to the SDK's major version. An ordinary call already carries it:

```python
from anthropic import Anthropic

client = Anthropic()
client.messages.create(
    max_tokens=1024,
    messages=[{"role": "user", "content": "Plan two days in Lisbon."}],
    model="claude-opus-5-6",
)
```

The startup can drop its old header constant. An override is possible through `default_headers` on the client or `extra_headers` on a request, but replacing default headers might cause incorrect types and other unexpected or undefined behavior in the SDK.